Keeping work use of Claude apart from home use calls for two accounts, one for each purpose. With Claude Cowork in the cloud, the same sessions and files appear on desktop, web, and mobile for a given login, so the dividing line is the Claude account. Sharing a login is not a supported arrangement.